**Q: I'm new to vision on the Claude API. I asked Claude for a bounding box around a button and got four numbers back. What are they measured against?**

They are pixel positions in the image Claude actually processes, which is the image you submitted after any resize has been applied. The origin (0, 0) is the top-left corner. This holds for every kind of location Claude returns: bounding boxes, click points and positions of UI elements.

The words "after any resize" matter in practice. If your upload was downscaled to fit the model's image limits, the numbers describe the smaller version, and drawing them straight onto your original file will put the box in the wrong place.